A forecast worded as "Churn will be 4.73% next quarter" suggests a level of certainty that is not warranted. That made-up sentence serves as the example of false precision, meaning a number given more exactly than is justified, in Anthropic's data plugin from the anthropics/knowledge-work-plugins repository. The warning belongs to the plugin's statistical-analysis skill, where it carries the title "Anchoring on Specific Numbers".